**Q: To accept or reject a connector request with the Anthropic Go SDK, do I call Update and change its status?**

No. The beta resource `client.Beta.Organization.ConnectorRequests` in anthropic-sdk-go has no `Update` method. It has a dedicated method for each decision. `Approve` sends POST /v1/organizations/connector_requests/{directory_connector_id}/approve, and `Deny` sends POST /v1/organizations/connector_requests/{directory_connector_id}/deny.

```go
var approveBody anthropic.BetaOrganizationConnectorRequestApproveParams
approved, err := client.Beta.Organization.ConnectorRequests.Approve(ctx, directoryConnectorID, approveBody)

var denyParams anthropic.BetaOrganizationConnectorRequestDenyParams
denied, err := client.Beta.Organization.ConnectorRequests.Deny(ctx, directoryConnectorID, denyParams)
```

The two methods have separate params types but share a return type: each gives back `*anthropic.BetaConnectorRequest` and an `error`. In both, the first argument is a `context.Context`, and the second is the `directoryConnectorID` string that identifies the request.